An equities trader repeats the same handful of studies often, and she would like the working file and the plots built for her each time. The setup in Anthropic's guide "The AI Investment Firm" addresses this directly. In it, traders get either Claude Code or a lightweight agent app, running inside a sandbox. That environment comes with skills for the trading desk's standard analyses, such as transaction cost analysis (TCA) or venue comparison.

The trader runs her analysis through the matching skill, and Claude produces the notebook and the charts. The guide lists this arrangement, "Running trader analyses in a sandbox", among its main use cases for front-office trading and execution.